BlockchainQuery is a Claude marketplace plugin that lets Claude query eight kinds of blockchain data: balances, transactions, blocks, smart contracts, token metadata, staking positions, governance proposals and domain resolution. According to its listing, these are live lookups, served in real time through Pocket Network's decentralized RPC (remote procedure call) gateway, and none of them calls for an API key or authentication.